On a market-research dashboard, a counter shows how many background jobs the agent still has going, but it drops as soon as an error appears, even though the job has not finished. The dashboard sits on a Claude Managed Agents (beta) session with dynamic workflows, where the agent starts runs to process work with many pieces. No endpoint lists runs, so the client keeps its own set of open run IDs. A run enters the set on `workflow_run.created` and leaves it on `workflow_run.status_ended`. The counter's bug is reacting to `workflow_run.error`, which is not the end of a run and must leave the set unchanged. In Python, with `stream` as the session's open event stream:

```python
open_runs: set[str] = set()
for event in stream:
    match event.type:
        case "workflow_run.created":
            open_runs.add(event.workflow_run_id)
        case "workflow_run.status_ended":
            open_runs.discard(event.workflow_run_id)
```